A controller at a logistics firm watches her staff lose the last week of every month to sorting card charges, and she wonders how much of that work software can take over. Anthropic's case study on Brex, the corporate card and spend management platform, gives one company's reported answer. It says Claude helps Brex automate 75% of expense transactions and save customers 169,000 hours per month on expenses and accounting through automation. Brex runs Claude in Amazon Bedrock to do this. The 169,000 hours is a monthly figure for Brex's customers together, not for a single company, and it covers accounting as well as expenses. When she quotes the numbers to her finance chief, she should present them as the results Anthropic's case study reports for Brex.